An operations manager at a contract machine shop finds that every customer inquiry with a gap gets stamped "incomplete." That one label covers both a request that never gave packaging and a request that gave two delivery dates. She wants to know why a structured intake would treat these differently.

The `customer-inquiry-intake` skill in Anthropic's Claude for Manufacturing plugin keeps them in two separate lists, called registers. The missing register holds fields that were never stated. The ambiguous register holds fields stated contradictorily in two places. The skill's registers reference says these two states get collapsed into "incomplete" everywhere else, and that keeping them apart is most of the value of a structured intake. The reason is that they are different problems: a missing field needs a question to the customer, while an ambiguous one needs a decision, usually by the estimator.